A software team at a transportation agency reports that the desktop app works for everyone, but they can't use Claude from the terminal. The same week, a budget analyst asks why she can't use Claude inside her spreadsheets. Nobody remembers turning anything off.

The defaults in Claude for Government explain both reports. In the **Product availability** category of the **Config** page in the admin portal, the **Claude Desktop** setting is on by default. The **Claude Code** setting, which makes the Claude Code command-line tool available, is off by default. So is **Claude for Microsoft 365**, which makes the add-in for Excel, Word, and PowerPoint available.

A tenant administrator or organization owner turns on **Claude Code** for the developers and **Claude for Microsoft 365** for the analyst. An organization can't turn on a product that the tenant has turned off.